**Reading the identifier of a deleted resource in Java**

To identify what was just deleted, newer Anthropic Java SDK code reads a field that carries the resource's name, such as `message_batch_id`, `skill_id` or `telemetry_destination_id`. Those fields and similar ones appeared on 2026-12-14 in 3.22.0. Claude Tag delete responses received resource-named fields on 2026-12-18 in 3.25.0, and further delete responses got them on 2026-12-21 in 3.26.0. Each of these releases deprecated the older generic field, `id`.